An application still on `claude-haiku-4-5-20251001` or `claude-opus-4-5-20251101` can have Claude retrieve webpages and PDFs by URL, but those two models predate the Claude 4.6 cutoff for filtering fetched content with code. The other supported 4-series models, `claude-sonnet-4-6`, `claude-opus-4-6`, `claude-opus-4-7` and `claude-opus-4-8`, meet that cutoff. On Claude Platform the retrieval capability is the web fetch tool, and the code-based trimming that reduces token use is its dynamic filtering feature.